OpenSSL 3 is the version used when you switch a Claude Enterprise MCP tunnel install to a certificate authority (CA) that setup added, the repair for a previously working install whose stored CA was lost. Where you do the work depends on the deployment tool: in the cluster on Helm, or on the first host on Docker Compose. For a research preview tunnel in claude.ai, the instructions hold only on release 3.0.0 or later.